The allotment society's planting-calendar agent is plainly alive, since its replies keep arriving. Yet the link in its logs opens an Anthropic Console page saying "Session not found", and the volunteer developer fears that the record was wiped.

A likelier explanation is in the link. A Claude Managed Agents trace URL has the form `https://platform.claude.com/workspaces/{workspace}/agents/sessions/{session_id}`, and a link with `default` as the workspace lands on that page when the session lives in another workspace. The Console has no workspace-agnostic session route, and it does not redirect automatically to the right place.

The immediate fix is on the page itself: the "Search workspaces" button locates the session. For future links, the developer replaces `default` with the ID of the workspace that the API key belongs to, copied from the Console URL bar, because the session response doesn't carry it.